**Teacher Side and Student Side of a Science Lesson: A Comparison**

Anthropic's `k12-lesson-plan-creation` skill (repository anthropics/k12-teacher-skills) stores science lesson content in a file called `lesson.json`, and several of its objects split into a `teacher` field and a `student` field. The two fields hold different content in each case.

*Anchoring phenomenon, `shared.anchor_task`.* Students get a description of what they observe or do. The teacher gets guidance on presenting the phenomenon without explaining it.

*Investigation and explanation tasks, `shared.t1` through `shared.tN`.* The student field is the task in the words students will read, while the teacher field is a facilitation script. These tasks can also hold material that belongs to both sides: an optional `stimulus` list of data-table or diagram blocks appears on the teacher page and the student page alike.

*Exit ticket, `shared.exit_ticket`.* Here the student prompt is the standard field and the teacher's collection note is optional. The criteria for sorting responses are kept outside this object, in a `cards` block placed in the lesson plan after the exit ticket is pulled; `example_lesson.json` shows the arrangement.

Labels differ between the two audiences as well. The teacher's observation template lists look-fors, the student behaviors to watch for, and each one is prefixed with its dimension (Science and Engineering Practice, Disciplinary Core Idea or Crosscutting Concept) so the teacher knows which is being observed. Student pages use section headings in plain inquiry language, such as "What do you notice?" or "Investigation", which the skill tells Claude to compose directly in the document's sections.